Before his team relies on an assistant to prepare for client sit-downs, a branch manager wants to know what order it works in and whether it follows a repeatable routine.

The `client-review` skill, in the `meeting-prep-agent` plugin of Anthropic's `anthropics/financial-services` GitHub repository, gives Claude a six-step workflow:

1. Client Context
2. Portfolio Performance
3. Allocation Review
4. Talking Points
5. Proactive Recommendations
6. Output

The sequence begins with who the client is and what accounts they hold. It then moves to returns against benchmarks and to current versus target allocation. The fourth step generates a meeting agenda, the fifth suggests actions based on the review, and the sixth lists the finished materials, including a one-page summary. The manager can check any draft against these six headings to see whether a stage was left out.